Lucía's plugin collection is mostly a list of pointers to large projects hosted on GitHub. Her check keeps running out of time. She retried in the afternoon and again the next morning, with the same outcome.

She is calling Validate Plugin Marketplace Archive in the Plugins API for Claude Enterprise organizations, and the report shows:

```json
"manifest_error_code": "marketplace_validate_deadline_exceeded"
```

This code belongs to the group for which trying the same request again later is the advised step. It has an exception, though: it can recur when the plugin sources outside the marketplace are too many or too large. The endpoint fetches those outside sources from GitHub during validation. Repeated occurrences tell Lucía to look at how many outside sources her `marketplace.json` refers to and how big they are, and any automatic retry loop should have a cap.